Claude's administrative tools for Team and Enterprise plans give admins three controls, as listed on Anthropic's product overview page. Admins set access by team, manage spend limits and control tool permissions by department. Activity also streams to the organization's SIEM (its security information and event management system) through OpenTelemetry.